**What JSON goes in a deployment's `budget` field, and do I have to supply it at creation time?**

You can pass it either when you create a Claude Managed Agents scheduled deployment (beta) or later in an update. The field is `budget`, spelled `Budget` in the C# and Go SDKs, and it reuses the shape of a session budget:

```json
{
  "type": "limit",
  "max_list_cost": {"amount": "2000", "currency": "USD"}
}
```

`amount` is a string in cents, so `"2000"` is $20. Each session that the deployment starts receives this cap and behaves like any other budgeted session: when that session's own list cost reaches the cap, it pauses with `budget_reached`. The cost of other runs doesn't count toward it.